Marisol owns a landscaping business in Ohio with a dozen people on her crews. She already does much of her office work by talking to Claude, and she wonders whether paying her staff and handling the related tax paperwork could happen in the same place.

The Claude marketplace on claude.com has a listing that fits her question. It is called Check, and its summary line reads "Run payroll, manage workers, and file taxes via Check". The listing describes Check as a US payroll infrastructure platform, which matches a business whose workers are in the United States. The listing has an "Add to Claude" link, and the server it offers connects Claude to the Check Payroll API, through which payroll, worker management and tax filing are carried out.